# Claude Approvals: questions from pull request authors

Claude Approvals reports approval status on GitHub pull requests through the **Claude Approvals** check.

**The check's summary says that I don't count as an approval on my own pull request. What can I do?**
Post a new comment whose only text is `@claude approve`. You need write access to the repository. The comment can count as your approval of the latest commit, for this check. Adding a full SHA names a specific commit, and a fork's pull request must include it.

**How do I take that approval back?**
Edit or delete every `@claude approve` comment that you posted. An edited comment no longer counts as an approval, so changing the text back won't restore it. Approving again takes a new comment.

**I asked for a classifier rerun. Does my passing check pause until it finishes?**
You can't count on that. After `@claude approvals rerun <classifier>`, the earlier answer can count until the new one arrives, so the pull request can merge while the rerun is in progress.

**We're in observe mode and my title says Withheld. Why?**
Approvals is holding back a check that would pass. Another open pull request with the same latest commit is one possible reason. Read the check's summary to learn what clears it.

**We're in observe mode and I see no check at all.**
Look at the target branch. A pull request aimed at a branch other than the default gets no check unless it changes a policy or classifier file.